An `action` of `lapsed` in the Activity Feed of Anthropic's Compliance API signals that a Security posture attestation ended automatically because the check result, or the control's current value, differs from the one that it was saved against. This does not require a changed setting: Anthropic rewording the value is one way that the current value can change. Two limits apply. An attestation of a manual control never receives a `lapsed` activity, and some changes that could end an attestation do not produce one.